# AI Fluency for pK-12 Train the Trainer: What the Course Is

AI Fluency for pK-12 Train the Trainer is a Claude Academy course for educators working anywhere from pre-kindergarten through grade 12. It gets them ready to lead AI fluency training for their own colleagues. The aim is that educators steer the move toward AI in their schools and districts themselves, on terms they set.

Two organizations made the course together. One is Anthropic, the frontier AI safety company that makes Claude. The other is the American Federation of Teachers (AFT), a union whose members are professionals in education, healthcare, and public service. The partners describe the result as "built by educators, for educators." Anthropic's stated reason for the partnership is its belief that equipping people to use AI responsibly, and making sure AI contributes safely to society, requires engaging with a wide range of human perspectives and experiences.

The course does not start from scratch. It takes an existing course, AI Fluency for pK–12 Educators, and adapts it into a train-the-trainer format. In that format the person taking the course is preparing to become a facilitator who runs AI fluency learning for other educators.

The organizing idea of the workshop materials is the 4D Framework. Its name comes from four parts that each begin with the letter D:

1. Delegation
2. Description
3. Discernment
4. Diligence

In practical terms, the course is short: it runs 45 minutes. Finishing it does not earn a completion badge.